**Tracing an existing Claude integration without editing call sites**

Imagine a service that calls Claude through the Anthropic SDK from dozens of places. Giving it OpenTelemetry tracing does not mean rewriting those calls. The work is a registration step that must run earlier than whichever request should be the first one traced. After that, the SDK uses what the application registered to produce a span for each request it sends. The registered object builds spans and hands them to the application's exporter, and OpenTelemetry calls it a tracer provider.